"Protect your permission screen" is a step of connector sign-up with Claude (beta) that guards against a browser being tricked into the wrong account, for instance through an emailed sign-in link. It has three parts:

* The allow button is a `POST` form under your cross-site request forgery (CSRF) protection, with a token tied to the session.
* The form includes the displayed account's ID. Continue only if it matches the account logged in to the browser's session. If not, show the login page or redisplay the screen for the logged-in account.
* Other sites can't frame the screen.